**Creating an agent through the Go SDK's beta Bedrock namespace**

To make a new agent from Go under the beta Bedrock namespace of anthropic-sdk-go, a program prepares an `anthropic.BetaBedrockAgentNewParams` struct and has the SDK issue a POST request to /v1/agents. The result arrives as `(*anthropic.BetaManagedAgentsBedrockAgent, error)`. The method for this job is `New` on `client.Beta.Bedrock.Agents`. Below, `client` is the SDK client and `ctx` is a `context.Context`.

```go
var params anthropic.BetaBedrockAgentNewParams
agent, err := client.Beta.Bedrock.Agents.New(ctx, params)
```